**Picking up ad jobs that were started earlier in the QuickDesign CLI**

Collecting all finished ads from an earlier Advantage+ batch, QuickDesign's 16-concept run, takes one command that resumes polling and downloads each completed concept into a directory:

```
quickdesign ad-creator batch-wait <batchId> -o ./ads
```

For a single look at the batch without polling, there is `batch-status <batchId>`. Single-concept jobs are tracked by request id rather than batch id: `wait <requestId>` resumes polling and `status <requestId>` checks once. All four live in the QuickDesign CLI's `ad-creator` group.